**How to prepare for adding Claude to a Google Meet call**

Claude Meetings is a beta feature, announced by Anthropic on November 12, 2026, in which Claude takes part in Google Meet calls. These steps cover what to settle before using it.

1. **Check the setting for your plan.** If your organization is on the Claude Team plan, Claude Meetings is on by default, although an Owner can turn it off. If you are on the Enterprise plan, an Owner needs to turn it on first.

2. **Check the guest setting separately.** Joining calls with outside guests is its own setting and follows the same pattern. Team plans have it on by default with an Owner able to switch it off, while on Enterprise plans an Owner has to switch it on.

3. **Confirm that participants accept transcription.** Anthropic's instruction reads: "Before you add Claude or turn on auto-join, make sure everyone on your calls is okay with being transcribed." The check comes first in both cases, whether you add Claude to a call yourself or enable auto-join.

4. **Add Claude to the call.** Claude enters the Google Meet call as a participant that others can see.

5. **Leave the write-up to Claude.** The notes and action items are written by Claude, so you don't need to assign a note-taker from among the attendees.